Automatic sync keeps a GitHub-synced organization plugin marketplace (on Claude Team and Enterprise plans) in step with its repository. Once enabled, it fires each time a pull request is merged into the repository's default branch, whether or not the plugin's version number was bumped. Pushing straight to the default branch also starts a sync, provided the repository's webhook has been set up. A marketplace that still offers "Configure webhook" has no webhook yet. Pushes to any other branch are ignored by automatic sync.